Port 4010 is where a test run starts its mock API server, in a repository that has a mock script. There are two exceptions: a mock server is already up, or the variable `TEST_API_BASE_URL` is set. Node is required for the server. The anthropic-sdk-rust `CLAUDE.md` describes this as the behavior of `./scripts/test`, and it names the script that runs the server separately:

```
./scripts/mock
```

With no spec path or URL, `./scripts/mock` serves `scripts/mock-spec.json.gz`. Adding `--daemon` puts it in the background.